A payments company is porting its Slack configuration tool from PHP to Go and Java. The developer copies the field name `environmentID` into both ports, and it matches neither SDK.

The setting names of the Claude Tag API, a beta API for Claude Enterprise organizations only, are spelled differently per SDK language:

| API name | C# and Go | Java | PHP |
| --- | --- | --- | --- |
| `environment_id` | `EnvironmentID` | `environmentId` | `environmentID` |
| `guest_policy` | `GuestPolicy` | `guestPolicy` | `guestPolicy` |
| `reply_mode` | `ReplyMode` | `replyMode` | `replyMode` |

C# and Go also capitalize the other three settings as `Enabled`, `Instructions` and `Model`.

The Go port therefore needs `EnvironmentID`, and the Java port needs `environmentId` with a lowercase final `d`. Java and PHP agree on `guestPolicy` and `replyMode`, so those two names carry over from PHP to Java unchanged.